Two of the Claude Tag API's organization restrictions, non-US data storage and lack of cloud sessions, affect additions to a Bundle while permitting removals. An organization that stores its data outside the US receives `503` on every try of a request that adds. One that isn't enabled to run Claude's sessions in the cloud can receive `403` with `remote_sessions_not_enabled` on such a request. Requests that only remove are allowed for both. The API is in beta for Claude Enterprise organizations only.